Marisol maintains the tooling for a university research lab. Each graduate student has set up Claude Code differently, and she has been answering setup questions one at a time in the hallway. She wants a shared set of lessons to point everyone to.

"Configure Claude", a section of the Claude Academy course "Claude Code in action", is the part devoted to configuration. It holds four lessons, more than any other section of the course:

- "A CLAUDE.md that follows"
- "Verification skills"
- "Permission modes"
- "Hooks"

Marisol can ask the students to open the course and take those four lessons in the listed order, beginning with "A CLAUDE.md that follows" and ending with "Hooks". A student with a question about a single topic, such as permission modes, can go to the lesson with that title.